**Q: We've got agents running across several departments now, and leadership keeps asking whether to keep funding them. What should we be tracking to answer that?**

Track operational errors, response times and compliance scores. Those are the three measures that Anthropic's financial services guide to building autonomous AI agents names under "Measure real impact," one of its recommendations for Phase 3 of the roadmap, when an institution scales agents across the enterprise. The guide connects this measurement directly to funding: it says to show concrete ROI (return on investment) in order to secure continued investment. In the same phase it also recommends deploying agent networks and implementing proper governance.